**Where plugin analytics in Claude Code come from**

Plugin analytics in Claude Code are themselves supplied by a plugin. When a plugin raises `telemetry.log` or `telemetry.mark`, the behaviour of each event comes from hooks that sit on it, constructed from the nouns, meaning the pieces of the `$` interface, passed to an `engine.create` step. Some engines lack `$.telemetry` entirely; on those, that `engine.create` step supplies the noun, so both calls remain available. The component responsible is the `telemetry` mod, which ships inside Claude Code as a built-in plugin driven by a hooks module.